**Q: Our load balancer already terminates TLS. Should I also hand the self-hosted Agent Proxy a certificate, to cover both bases?**

No. Claude Code's self-hosted Agent Proxy has two ways to set up TLS, and you use only one of them.

Since your load balancer terminates TLS in front of the proxy, set this environment variable, which defaults to `false`. The same setting applies when another proxy does the terminating.

```bash
export SELF_HOSTED_AGENT_PROXY_TLS_TERMINATED_IN_FRONT=true
```

The alternative is TLS at the proxy's own listener. That needs both the listener certificate and its private key, and neither variable has a default:

```bash
export SELF_HOSTED_AGENT_PROXY_TLS_CERT_FILE=/etc/agent-proxy/listener.crt
export SELF_HOSTED_AGENT_PROXY_TLS_KEY_FILE=/etc/agent-proxy/listener.key
```

The proxy reads these variables when it starts.